**Putting yesterday's wording back**

To return an agent's stored note to how it read yesterday, copy the old text forward yourself, because Claude Managed Agents memory stores (beta) offer no restore call. In this Python SDK example, `version_id` is the ID of yesterday's `memver_...` snapshot, `mem` is the note and `store` is its store:

```python
version = client.beta.memory_stores.memory_versions.retrieve(
    version_id,
    memory_store_id=store.id,
)
client.beta.memory_stores.memories.update(
    mem.id,
    memory_store_id=store.id,
    content=version.content,
)
```

If the note has been deleted, `update()` is replaced by `client.beta.memory_stores.memories.create()`, provided that the snapshot hasn't aged out of retention.